Someone browsing Anthropic's anthropics/knowledge-work-plugins repository on GitHub will find a folder at `partner-built/brand-voice`. The plugin inside was made by Tribe AI, whose site is tribe.ai, and was built as a launch partner of Claude Cowork. It deals with keeping AI-written content consistent with how a company communicates, and its name is Brand Voice.